# What a successful service account removal means in the Claude API

An organization removes a service account from a workspace by sending `DELETE /v1/organizations/workspaces/{workspace_id}/service_accounts/{service_account_id}`. The Claude API calls this operation Delete Service Account Workspace Member, and it authenticates only with an OAuth access token that has the `org:admin` scope, not with an Admin API key.

The operation is idempotent. An idempotent request can be repeated without the repeat counting as a failure, and here that means a membership removed earlier still produces HTTP 200 when it is deleted again. A client that lost its connection before seeing the first answer can simply resend the request.

The response body describes the request. Its `type` is `"service_account_workspace_member_deleted"`, and it carries the two tagged IDs that the caller named: `service_account_id` in the form `svac_...` and `workspace_id` in the form `wrkspc_...`. None of the three fields says whether a membership existed before the call or what membership remains after it.

That distinction matters most in the default workspace, where two kinds of membership come into play: an explicit membership row and an implicit `workspace_user` membership. Suppose a service account has an explicit row in the default workspace and an administrator deletes it. The row goes away, and the account reverts to the implicit `workspace_user` membership instead of leaving the workspace. If the administrator sends the same DELETE once more, it now targets the implicit membership, returns 200 and changes nothing.